Tenants of a property-management portal ask an assistant why their heating bill jumped. It then pulls meter readings and tariffs through several tool calls, and the chat window stays blank long enough that people reload the page.

Progress updates on the Claude Messages API suit this. They are short notes Claude writes between tool calls about what it found and what it does next, and an app can show them as a status line. The feature is in beta on select models, Claude Sonnet 5.5 among them. Set `thinking.display` to `"updates"` and send the beta `thinking-display-updates-2026-08-18` with each request. In the Python SDK, with the app's own `tools` and `messages`:

```python
response = client.beta.messages.create(
    model="claude-sonnet-5-5",
    max_tokens=16000,
    thinking={"type": "adaptive", "display": "updates"},
    betas=["thinking-display-updates-2026-08-18"],
    tools=tools,
    messages=messages,
)
```

Display every thinking block that has text. Claude Sonnet 5.5 may skip a note or write a short remark as a text block, so handle both cases.